**Q: I want Claude to tweak my iPhone widget. Is editing always safe for the list I've built up in it?**

Not always. When you ask Claude to change a Home Screen widget made with Claude for iOS, a beta feature on the Pro, Max, and Ultra plans, two kinds of change erase what you entered.

The first adds something: a site, or more access. The second removes something: a connected app, your location, Claude, or content that comes from a scheduled task or a chat.

So asking Claude to pull data from a new website, or to stop using your location, clears the list. Check whether your request falls into either group before you send it, because entries don't sync to another device and aren't in device backups.